Extending a project tag key's list with another value takes a POST request among the Claude API's beta organization endpoints. Sending a value that the list already holds alters nothing about that value, which comes back in the response as it was. This operation is `POST /v1/organizations/apps/project_tag_keys/{project_tag_key_id}/values`, with the tag key's ID in the path, and its name in the reference is Add Project Tag Value.